The Zoom Plugin's rate-limits reference sorts example Zoom endpoints into the categories that determine their rate limits. Light includes Add Meeting Registrant, Get A Meeting, Get Meeting Recordings, Update A Meeting and Delete Meeting Recordings. Medium includes Create Meeting, Get Past Meeting Participants, List All Recordings, List Meetings and List Webinars. Heavy includes Get Daily Usage Report and List Devices. The plugin is a partner-built Claude plugin in Anthropic's knowledge-work-plugins repository.